# Worked Example: An Adoption Dashboard Built on the Claude API

An operations analyst wants a dashboard that shows how her organization uses Claude. She maps each panel to one of the Claude API's beta Organization endpoints.

**Panel 1, the monthly overview.** She needs totals for the whole organization, so she picks Get Activity Summaries, which returns organization-wide activity summaries for a date range.

```
GET /v1/organizations/analytics/summaries
```

**Panel 2, yesterday's users.** List User Activity reports activity per user for a given day. Its pagination is cursor-based, so her job reads the results page by page.

```
GET /v1/organizations/analytics/users
```

**Panel 3, developers.** Daily aggregated usage metrics for Claude Code users come from Get Claude Code Usage Report. Anthropic describes it as enabling organizations to analyze developer productivity and build custom dashboards.

```
GET /v1/organizations/usage_report/claude_code
```

**Panel 4, connectors, skills and plugins.** Three calls fill this panel, each for a given day. The connector and skill endpoints return usage per connector and per skill with cursor-based pagination. The plugin endpoint returns both install and invocation usage per plugin, with pagination.

```
GET /v1/organizations/analytics/connectors
GET /v1/organizations/analytics/skills
GET /v1/organizations/analytics/plugins
```

**Panel 5, artifacts.** To chart which kinds of artifacts were created, she uses Get Artifact Activity. It returns a given day's artifact-creation activity broken out by MIME type, the label that identifies a content format.

```
GET /v1/organizations/analytics/artifacts
```

Panels 2, 4 and 5 each describe one day, while panel 1 spans the range that she chooses.